Tamar Petrovic runs revenue operations at a software distributor whose reps log every deal in a CRM that she could not find among the servers pre-configured in Anthropic's sales plugin. She wondered whether the team would have to switch products to use it.

A switch is unnecessary as long as an MCP server for that CRM is available. The plugins in Anthropic's knowledge-work-plugins GitHub repository, the sales plugin among them, are tool-agnostic. Their workflows are written around categories of tool, such as CRM, chat and email, and are not tied to particular products. The plugin's `.mcp.json` file pre-configures a specific set of MCP servers, which are the connectors that link it to outside tools, but any MCP server in the same category works. Tamar can connect a server for her team's CRM, and the sales skills treat it as the CRM.